An engineer building a maintenance assistant for wind-turbine crews has uploaded a service manual from Rust. She looks through `client.files()` for some method that asks Claude a question about the manual and finds only ways to manage files.

The question travels through the ordinary Messages API. In the Anthropic Rust SDK, the Files API provides the file ID, and a message that references that ID is sent with `client.messages().create`.

```rust
use anthropic::types::messages::{ContentBlockParam, DocumentBlockParam};

let question = MessageParam::user([
    DocumentBlockParam::from_file_id(&file.id).into(),
    ContentBlockParam::text("Summarize the gearbox checks."),
]);
let params = MessageCreateParams::new("claude-opus-5-6", [question], 16000);
println!("{}", client.messages().create(params).await?.text());
```

`file` is the object that `client.files().upload(upload).await?` returned. `MessageCreateParams::new` builds the request for the model `claude-opus-5-6` with `question` in its message list. Calling `.text()` on the awaited response gives the reply text, which this code prints.